While reviewing paperwork at his desk, a backend engineer leaves Claude Code running in another window. He wants to tell at a glance whether work is still going or whether it has stopped to wait for his permission.

The example desk pet from Anthropic's claude-desktop-buddy repository, an ESP32 device linked to the Claude desktop app over Bluetooth Low Energy, has a separate state for each case. When sessions are actively running, it enters `busy` and appears sweating and working. When an approval is pending, it enters `attention`, looks alert, and its LED blinks.

A sweating pet therefore means sessions are running, and a blinking LED means a prompt is waiting for him. He can answer on the device: button A on the front approves, and button B on the right denies. The screen normally powers off after 30s without interaction but is kept on while an approval prompt is up.